A cleanup script for a genealogy research app loops over all helpers at closing time and tells each one to stop. Most calls pass quietly, but the script sometimes crashes with an HTTP 400.

The outcome of a `user.interrupt` event in Claude Managed Agents (beta, header `managed-agents-2026-04-01`) depends on the state of the session thread that it names in `session_thread_id`. Against a child thread (any thread other than the primary) that is idle with the stop reason `end_turn` or `budget_reached`, the interrupt is a no-op, so those calls change nothing. An interrupt that names a terminated thread returns a 400 error, which accounts for the crashes.

The script can narrow its targets by listing threads with the `statuses[]` query parameter, for example `?statuses[]=running`, and it should still handle a 400 response from the interrupt.